**Suppose I send a new message while a tool call is still running, and the call completes afterward. My understanding is that my post-tool hook still fires. Can you confirm?**

Confirmed for Claude Code 2.1.319. PostToolUse hooks, the hooks that run after a tool call, were changed in that release to run on tool calls that finish after a new message interrupts the turn. There is a time limit in this case: the hook gets up to 10 seconds to finish. If your PostToolUse hook does slow work, compare its running time with that 10-second allowance, because it applies whenever you interrupt a turn and a tool call completes after the interruption.